**Q: Which kinds of clicks does Claude's browser use tool have? Shift-click too?**

Five click members come with `browser_toolset_20260801` on the Claude API: `left_click`, `right_click`, `middle_click`, `double_click`, and `triple_click`. All five share the same inputs. The `target` is a `Target`, meaning either a coordinate or a referenced element. The optional `tab_id` picks the tab and defaults to the active one.

Shift-click is a normal click with the optional `modifiers` input, a chord that stays held during the click. Values look like `"shift"` or `"ctrl+shift"`, and your application holds those keys while it performs the click in its browser. `double_click` and `triple_click` use the left button, and a triple click typically selects a line or paragraph.